**Which tools come with the Clerq MCP, and how many are there?**

There are five. The Claude marketplace listing for the Clerq MCP, a plugin for semantic patent retrieval and analysis, names these tools:

- `find_similar_patents`
- `get_patentability_triage`
- `get_patents`
- `natural_language_patent_search`
- `start_patentability_triage`

Two of the five names refer to patentability triage: `start_patentability_triage` and `get_patentability_triage`. The remaining three names, `find_similar_patents`, `get_patents` and `natural_language_patent_search`, refer to finding, getting or searching for patents. Clerq's listing presents the plugin as a whole as a way for workflows driven by large language models to use Clerq's proprietary semantic patent search engine.